**Q: When ticket-deflector (from Anthropic's small-business plugin) can't find a customer's payment, I assume it finishes the reply and adds a footnote at the bottom?**

A footnote at the end is the pattern the skill's gotchas file marks as bad: drafting as if all data were available and then adding "Note: I couldn't find a PayPal transaction." Instead, the skill tells Claude to insert the notice about missing data inside the draft, at the exact sentence where it matters. The file's good example reads:

> Hi Sarah, thanks for reaching out. I've looked into your order *[Note: No PayPal transaction found for this email — verify order ID before sending]* and want to get this sorted.

Placed there, the owner sees the problem before clicking send.